`enforcement_actions` is an array on the `BetaUserProfile` object that the Claude API returns for a user profile (beta), including from `POST /v1/user_profiles`. It lists the enforcement actions currently open on that profile, and each entry has a `type` of `restriction` or `ban`. When no action is open, the array is empty. Under the `user-profiles-2026-09-04` beta header and earlier ones, the field is absent from the response altogether.

```json
{ "enforcement_actions": [] }
```